An application that remembers what it sent in an earlier Messages API call has a ready-made place to split its history. It can compact precisely the `messages` of that call and retain whatever was added to the history afterward. For Claude models with preserved thinking that receive thinking blocks back, this boundary satisfies the kept-thinking condition on cut placement. It is one valid cut for keep-tail compaction, the beta (header `compact-2026-09-04`) that replaces older turns with a summary block and sends recent turns after it word for word.